**Q: We maintain an MCP SDK. Can we keep our own status labels like "needs-more-info" and "triaged", as long as they mean roughly the same thing?**

No. Model Context Protocol (MCP) SDK repositories must use the exact status label names, spelled the same way in every repository. There are five of them, and you pick one per issue:

- `needs confirmation`
- `needs repro`
- `ready for work`
- `good first issue`
- `help wanted`

Your "needs-more-info" label corresponds most closely to `needs repro`, which marks an issue with too little information to reproduce, so rename it to that exact string. A status label describes where an issue stands, and it is separate from the type label (`bug`, `enhancement` or `question`) and from the priority label (`P0` to `P3`).